**Can Claude be told when the disk is filling up during a session? I tried a variable in settings.json and saw nothing.**

Claude Code v2.1.304 or later offers `CLAUDE_CODE_WARN_DISK_FREE_GIB`. Give it a whole number of GiB. When free space on the filesystem holding the working directory drops under that threshold, Claude Code warns Claude with a system reminder stating how much space remains.

Your attempt had no effect because Claude Code ignores this variable when it arrives through a settings `env` block. Put it in the environment that launches Claude Code:

```bash
export CLAUDE_CODE_WARN_DISK_FREE_GIB=10
claude
```

Use plain digits only. Leaving it unset, setting `0`, or writing something like `10G` keeps the reminder off.